`handleZoomWebhook` is the webhook handler pattern that the Zoom plugin's samples reference extracts from Zoom's chatbot-nodejs-quickstart. It calls `verifyZoomWebhookSignature(req)` before anything else, reads `event` and `payload` from `req.body`, and switches on the event name. A `bot_notification` event goes to the bot-notification handler, and `interactive_message_actions` goes to the button-click handler.

```javascript
async function handleZoomWebhook(req, res) {
  verifyZoomWebhookSignature(req);
  
  const { event, payload } = req.body;
  
  switch (event) {
    case 'bot_notification':
      return handleBotNotification(payload, res);
    case 'interactive_message_actions':
      return handleButtonClick(payload, res);
    // ... more cases
  }
}
```